**I'd like to dial `output_config.effort` down for easy turns in a cached conversation and back up for hard ones. Any catch?**

There is one: it can cost you the cache. With Claude API prompt caching, changing thinking parameters invalidates cached message prefixes, and it can invalidate cached system prompts and tools as well. This covers switching thinking modes and, in extended mode, changing the budget. The reason is that the thinking configuration is rendered into the prompt, so the prompt differs even when your own text is untouched.

Changing the `output_config.effort` value can do the same. To keep reading cached content through a conversation, hold effort and thinking settings constant from turn to turn.